Remote Control stays connected when you run `/branch` in the Claude Code CLI. `/branch` copies the conversation so far and switches the running process into that copy. A phone or browser that is connected to the session through Remote Control follows you into the branch, and it keeps receiving new messages there after the switch.